A greenhouse-monitoring app passes temperature units around as loose strings, and its lookup logic sits in a file far from the parameter list. With class-based tools in the Anthropic Java SDK, both can live in one place. A tool is a function that Claude can ask your code to call, and its class may declare an enum-typed field as a parameter. The same class can hold a method such as `execute()` that does the work and returns a plain result object.

```java
enum Unit { CELSIUS, FAHRENHEIT }

static class GetWeather {
    public String location;
    public Unit unit;

    public Weather execute() {
        return new Weather("27C"); // placeholder for the real lookup
    }
}

static class Weather {
    public String temperature;

    public Weather(String temperature) {
        this.temperature = temperature;
    }
}
```

In a manual loop on the beta Messages API, your own code calls `execute()` and returns the `Weather` object to Claude.